**The tool execution span in Office agents telemetry**

Office agents, the Claude add-ins for Excel, Word, PowerPoint and Outlook, can export traces to an organization's own OpenTelemetry collector. The option is available to Claude Enterprise organizations and to direct-provider deployments (Amazon Bedrock, Google Vertex AI or a gateway). Each user turn becomes a tree of spans, and the span that serves as the primary record of what the model did to the Office document is `agent.tool_execution`. One is emitted for every tool call. Its SpanKind is INTERNAL, and its parent is the `agent.stream` span, which represents one API call to Claude.

Two attributes identify the call. `tool_name` names the tool, for example `get_cell_ranges`, `execute_office_js` or `edit_slide_xml`, while `tool.id` is unique to the single invocation. Three more attributes classify it:

| Attribute | Values |
| --- | --- |
| `tool.caller` | `server`, `client` |
| `tool.owner` | `first_party`, `mcp`, `server` |
| `tool.read_write` | `read`, `write`, `read_write` |

Permission is recorded in `tool.accept_decision`. The value `manual` means that the user approved this particular action, `auto_accept` means that the user had granted standing approval earlier, and `deferred` means that the action was queued for later review. Counting these values across spans shows an organization its approval patterns.

The outcome appears in the boolean `tool.success`. A failed call also has `tool.error_type`, which classifies the error and is present on failure. The span's lifecycle is marked by timestamped span events named `tool_init`, `tool_run`, `tool_result` and `tool_error`, and the last of these carries an `error_type` attribute.